**Q: I want to grab the frames of whatever someone is screen sharing in a Zoom meeting from my Windows C++ app. Once I'm receiving them, I can treat the frame size as fixed, right?**

Don't count on a fixed size. The zoom-meeting-sdk-windows skill, from the partner-built Zoom plugin in Anthropic's knowledge-work-plugins repository, says to handle dynamic resolution when capturing screen share raw data with the Zoom Windows Meeting SDK. Its other instruction is to subscribe to this raw data type:

```
RAW_DATA_TYPE_SHARE
```

Both points are covered in the skill's Share Raw Data Capture guide, `examples/share-raw-data-capture.md`, which deals with YUV420 frames from shared content. If no frames arrive, the skill points to its Common Issues document.